A team lead wants a reminder, "Check the style guide first", to appear whenever Claude asks a developer a question, and he also tried rewording the dialog through a mod. In VS Code the reminder shows but the rewording doesn't.

`AskUserQuestion` is the render site for the dialog Claude opens to ask a question. In the Claude Code VS Code extension, the panel keeps its own question card and draws the mod's elements above it. Props passed to `next` leave the card unchanged.

Adding content works when the returned tree holds Claude Code's drawing exactly once, below the mod's elements:

```javascript
on('ui.render', { component: 'AskUserQuestion' }, async ($, e, next) => {
  const { Box, Text } = $.ui.resolve(e)
  const theirs = await next(e)
  return Box({ flexDirection: 'column', children: [Text({ children: ['Check the style guide first'] }), theirs] })
})
```